**`createSdkMcpServer()` in the TypeScript Claude Agent SDK**

`createSdkMcpServer()` wraps custom tools in an in-process MCP server. It takes an object with a `name`, a `version` and a `tools` array holding tools built with `tool()`. The server it returns is then passed to `query`, under the `mcpServers` option, which makes the tools available to Claude.

```typescript
import { createSdkMcpServer } from "@anthropic-ai/claude-agent-sdk";

// convert is a tool defined with tool()
const converterServer = createSdkMcpServer({
  name: "converter",
  version: "1.0.0",
  tools: [convert]
});
```